The Chamelio connector lets Claude start a new workflow run in Chamelio, the platform for in-house legal teams. An NDA (non-disclosure agreement) request is the example that Chamelio's Claude marketplace listing gives. The run has a condition attached: Claude starts it after confirming the values with the user.